A freelance web designer remembers that the footer broke several turns ago and wants to see only what Claude edited then. In Claude Code's `/diff` pane, from the `diff` mod, a picker shows one earlier turn's edits instead of the working tree, read from the session's messages. It lists 63 turns at most, in pages.

Back on the working tree, she may wonder where her lockfile went. Noise, meaning lockfiles, generated files and test files, is listed apart and folded until she asks for it, as are files that changed before the session started.

In a folder of mockups with no git repository, `/diff` says so and opens nothing, though it still closes a pane that is open.